`response.stop_reason == "compaction"` is the branch where a Python client enforces a token budget under threshold compaction (Claude Messages API, beta `compact-2026-01-12`) with `pause_after_compaction` set. It increments the counter, appends the response, and requests a wrap-up if the estimate meets the budget. This test misses pauses where safeguards block the summary and the stop reason is `refusal`; looking for the `compaction` block catches every pause.

```python
if response.stop_reason == "compaction":
    n_compactions += 1
    messages.append({"role": "assistant", "content": response.content})

    if n_compactions * TRIGGER_THRESHOLD >= TOTAL_TOKEN_BUDGET:
        messages.append(
            {
                "role": "user",
                "content": "Please wrap up your current work and summarize the final state.",
            }
        )
```